**Any Claude user** is what the **Who can link** setting reads after Anthropic approves a Linked billing app (Claude Platform OAuth, beta). It replaces **Test users only**. At that point the app is live, its status on the OAuth apps page is **Active**, and the Claude Console hides the **Test users** list. Connections that test users made earlier remain in place. The other possible outcome of the review is **Not approved**, after which you can't publish the app again yourself.